A missing-dictionary error among the `[spellcheck]` lines of Claude Code's debug log (`~/.claude/debug/<session-id>.txt`) means the spell checker program has no dictionary for your `language` value. When `language` is unset, it means the checker has no default dictionary. Either install a dictionary or set `language` to one you already have, for example `en_GB` if hunspell has it:

```json
{
  "spellcheck": {
    "enabled": true,
    "checker": "hunspell",
    "language": "en_GB"
  }
}
```